**Order of work for the final egress policy**

The final egress policy of a running Helm MCP tunnel stack in Claude Enterprise is reached in a fixed order when the forward proxy was added under `mcpServers`:

1. In `values.yaml`, give `networkPolicy.egress.anthropic` the forward proxy's IP ranges and port.
2. Remove only the forward proxy from `networkPolicy.egress.mcpServers`.
3. Apply the change to the running tunnel stack.

These steps remove the pods' direct route to Anthropic. None of them begins until the check that each pod uses the forward proxy has passed.